**Q: After Claude Code's `/ship` opened my PR, `git push` complains that there's no upstream branch. I always fix that with `git push -u`. Fine here too?**

Not if you want a running watch to continue. `/ship` sets no upstream branch, which is why `git pull` or `git push` can ask for one. Setting an upstream, as `git push -u` does, changes git's settings, and that change ends a running watch, meaning Claude's ongoing work on the pull request under `/ship` or `/steward`. Name the remote and the branch in the command instead:

```shell
git push origin <branch>
```